Public scores for a newly released model reveal little about how it handles one scientist's own tasks, and releases are frequent. A personal benchmark that can be rerun gives an answer within minutes, and it pairs with a decision, made ahead of time, about what to do once AI improves at those tasks. Scientists create both in "Set benchmarks for the progress that matters to you", part of the Claude Academy beta course AI Fluency for Scientists.